The Legal Ambassadors Program is a community for legal professionals who build with Claude, where they can share their work and learn from each other. Anthropic announced it was launching the program on October 28, 2026, in the same announcement that introduced ready-to-use artifacts for Claude for Legal. People interested in joining were invited to sign up on a waitlist.